Anthropic's Claude for government page includes a testimonial about California whose speaker is not named. It describes using Anthropic technology "the California way: responsibly, transparently, and in service of people." The speaker adds: "AI should not replace the human work of government; it should help our workers move faster, solve problems more effectively, and deliver better results for Californians."